A developer at a property management firm is building an admin console. One planned screen shows every recurring Claude job that employees have set up, with a button to remove stale ones. He has spent an afternoon guessing at URL paths for it.

That screen cannot be built on the Compliance API. No Compliance API endpoint lists, retrieves, or deletes scheduled tasks, so neither the inventory nor the remove button has a call behind it.

What a Claude Enterprise organization can read is the sessions that runs produce. With a Compliance Access Key holding the `read:compliance_user_data` scope, the remote session list returns cloud runs of Cowork scheduled tasks, though not most runs of Claude Code cloud scheduled tasks. He can redesign the screen around those sessions and their transcripts. It has to be a viewing screen, since the session endpoints are read-only.